**Choosing video defaults from capability checks**

An app built on Zoom's Video SDK has to pick a default video quality and a renderer path, and it needs a fallback for poor networks. One approach bases the first two choices on capability checks from the Zoom Probe SDK and switches to an audio-first profile if network quality turns out to be poor. This pairing of Probe diagnostics with the session UX is the "Video Session Quality Predictor" scenario, documented in the `probe-sdk` skill of the partner-built Zoom plugin for Claude in `anthropics/knowledge-work-plugins`.